**A coworker typed `!restart` at Claude in Slack when it got stuck. What is that? Is it some kind of prompt trick?**

It's a command. In Claude Tag, which is Claude working in your Slack workspace, commands are exact words that begin with `!` and run a fixed action. That makes them different from an ordinary task, which you describe in your own words for Claude to carry out. `!restart` is the command for a stuck session. The wording has to be exact. Before reaching for it, note that a quiet thread under the working indicator usually means Claude is still working, and long tasks can take a minute or more before the first reply.